**Choosing which External Storage to activate**

To tell the Claude API which pending bucket to verify and make available, a caller places that storage's ID in the URL path of the request. Usually the value begins with the prefix `estrg_`. Callers going through Claude Platform on AWS supply the bucket ARN instead when the storage has `provider_config.type` equal to `aws`. In both cases the string fills `external_storage_id`, the only path parameter of the beta Activate External Storage method, which sits between `/v1/organizations/external_storage/` and `/activate`.